A ticketing agent for a community theater helpfully jotted the box-office system's access token into its long-term notes last week. The developer noticed today, deleted the file and wonders whether the cleanup is finished.

It is half finished. The notes are memories in a Claude Managed Agents memory store (public beta), where small text files persist across sessions. Every mutation of a memory produces an immutable snapshot called a memory version, with an ID beginning `memver_`, so the write that saved the token produced a version too.

The remedy for a leaked secret has two steps: delete the memory, and redact the affected memory versions. The developer still has to do the second. From now on, the token should be a vault `environment_variable` credential. Memories are returned verbatim into future contexts, which is why credentials, API keys and tokens never belong in a memory store.